**`tenant_usage_keys_disabled` (400)**

`tenant_usage_keys_disabled` is the code of a 400 error that a Claude for Government tenant usage key receives when the **Tenant usage keys** setting is off for the tenant. These beta keys read usage and estimated cost across organizations through the Analytics API. To clear the error, open the tenant admin portal, go to **Settings > Config**, expand **Tenant usage keys** under **Admin Console**, turn on its switch, and click **Save changes**. If the setting isn't visible, contact your Anthropic representative.